**Q: I assumed the cloud-provider offerings would trail the Claude API on outcomes, maybe with a shorter model list. True?**

The support listing shows no such gap. Outcomes, which let a Claude agent iterate on a deliverable until a grader judges it against your rubric, have a single support entry shared by three platforms:

- Claude API
- Claude Platform on AWS
- Claude Models on Google Cloud (Anthropic managed)

For all three, the supporting API is Managed Agents, the status is beta, and the model coverage is "All models." So the AWS and Google Cloud (Anthropic managed) options are at the same stage as the Claude API, and the Claude API has not left beta ahead of them. The required beta header is `managed-agents-2026-04-01`.